Interrupting running sessions is the first action in the **Update existing sessions** step for an agent that risk detection has flagged in Claude Managed Agents. Only after the interruption does the administrator go through the agent's sessions, updating the tools of each one or archiving it. The archive option deserves caution for two reasons: it can't be undone, and an archived session can lose its files.